**Q: Usage stats from Claude Code: covered by ZDR or not?**

Not if metrics logging is enabled. Claude Code is eligible for zero data retention (ZDR), either through a Commercial organization's Legacy ZDR arrangement for the Claude API (with pay-as-you-go API keys) or through ZDR for Claude Code on Claude Enterprise. That eligibility has an exception: with metrics logging turned on in Claude Code, productivity data such as usage statistics is exempted from ZDR and may be retained.

Check whether metrics logging is on before assuming that a ZDR arrangement includes those statistics.